# Worked example: moving a Claude Opus 5.6 agent between platforms

A team runs a coding agent on Claude Opus 5.6 through the Messages API on the Claude API. Its interface shows progress updates, the notes that Claude writes between tool calls, using `thinking.display` set to `"updates"` and the beta `thinking-display-updates-2026-08-18`. The team checks where that status line would survive a move.

**Google Cloud, or Microsoft Foundry hosted on Anthropic.** Both Google Cloud offerings (Anthropic managed and Google managed) and this Foundry option match the Claude API. The beta covers Claude Fable 5.2, Mythos 5.2, Fable 5.1, Mythos 5.1, Fable 5, Opus 5.6, Opus 5.5, Sonnet 5.6 and Sonnet 5.5. The model stays.

**Amazon Bedrock (bedrock-runtime).** The same nine models are supported. One request detail changes: the team puts the beta name in the request body's `anthropic_beta` array.

**Amazon Bedrock.** This entry is separate from bedrock-runtime, and its beta reaches five models: Claude Fable 5.1, Mythos 5.1, Fable 5, Opus 5.5 and Sonnet 5.5. Opus 5.6 is absent, so keeping the status line means switching, for example to Claude Opus 5.5.

**Claude Platform on AWS.** Seven models qualify: Claude Fable 5.2, Fable 5.1, Fable 5, Opus 5.6, Opus 5.5, Sonnet 5.6 and Sonnet 5.5. The agent moves as it is, though progress updates there aren't supported on either Mythos model.

**Microsoft Foundry (hosted on Azure).** Only Claude Opus 5.5, Sonnet 5.6 and Sonnet 5.5 are in the beta, which again rules out Opus 5.6.

Two of the destinations, Amazon Bedrock and Azure-hosted Foundry, would require a different model.